Prompts such as "Move off Google Cloud", "Migrate GKE to EKS" or "Estimate the cost of moving our Google Cloud setup to AWS" are suggested ways to begin work on moving from Google Cloud Platform (GCP) to Amazon Web Services (AWS). Others include "Migrate Cloud SQL to RDS" and "Migrate my GCP infrastructure to AWS". The project in question should contain Terraform files with the `.tf` extension. These are the usage instructions for the Migration to AWS plugin listed on claude.com.